A person who reserves certain parts of the week for other activities, such as weekday evenings, can have Claude put a small obstacle in the way during those periods. The friction is light and never amounts to a lockout, since going ahead is always allowed. Claude calls these reserved windows quiet hours, a beta control for people on the Free, Pro, Max, or Ultra plan.